What stands in for the Claude API key once the Managed Agents API is served from your own cloud account or data center? With the Anthropic-hosted service, a Claude API key authenticates your requests. In self-hosted Claude Managed Agents the API is the same, so the SDK and the `ant` CLI keep working, but requests go to your server and are authenticated by a key that setup generates. This generated credential is called the server API key.